**Subagent definitions as teammate roles (Claude Code agent teams)**

A subagent definition in Claude Code can serve as the role for an agent team teammate. Agent teams, in which a lead session coordinates other Claude Code instances called teammates, are experimental and stay off until you set `CLAUDE_CODE_EXPERIMENTAL_AGENT_TEAMS=1`. When a teammate is spawned, you can reference a subagent type from the project, user, managed, or plugin scope. This works in both display modes, in-process and split-pane. A role such as security-reviewer or test-runner is therefore written once and used either as a delegated subagent or as a teammate.